**Q: What should a CIM's investment highlights address, according to cim-builder, and how does price come into it?**

According to the cim-builder skill from Anthropic's Investment Banking plugin, the investment highlights, which are the key selling points in a Confidential Information Memorandum (CIM), should address the three things every buyer cares about: growth potential, margin profile and defensibility. Price enters through the narrative. The skill notes that the CIM sets expectations on valuation, and for that reason it says to make sure the narrative supports the asking price.